**MCP prompts**

In the Model Context Protocol (MCP), a prompt defines a set of user and assistant messages that the client can use. The prompt is written inside the MCP server, and the client requests it when needed. One example is a prompt named "format" that carries instructions to rewrite a document in Markdown. Because a prompt is expressed as messages, what the client retrieves is a conversation it can feed directly to Claude.